Some users would rather have a chat pause than see Claude Sonnet 5.6 or Sonnet 5.5 pass a flagged request to another Sonnet model automatically. A pause leaves two choices: send the unchanged message to a different model by hand, or edit it and try again on Sonnet 5.6 or Sonnet 5.5. Because automatic switching starts out enabled in Claude Code and the Claude apps (unlike the Claude API, where fallbacks are opt-in), getting the pause requires a settings change. Open Settings > Capabilities, or Config > MODEL & OUTPUT in Claude Code, and turn off "Switch models when a message is flagged."